While reviving a dormant data pipeline at a university lab, Amara copied a rule ID from last year's setup notes and tried to switch that workload identity federation rule on for the lab's new workspace. Her token had the right scope and the JSON was well formed, but the response was HTTP 400.

One cause to check is the state of the rule itself. The Claude API's Add Federation Rule Workspace endpoint, `POST /v1/organizations/federation_rules/{federation_rule_id}/workspaces` in the beta organization API, rejects archived federation rules with status 400. If a colleague archived the rule when the pipeline went quiet, resending the same request will not help. Amara needs to put the ID of a non-archived rule from her organization in the path, still authenticating with an OAuth access token that has the `org:admin` scope.